**Finding an organization's effective spend limits in Python**

An organization's effective spend limits are read with a GET request to /v1/organizations/spend_limits/effective. The records that come back are `SpendSummary` objects held in a `SyncPageCursor`. With the Anthropic Python SDK, start from the client, go to `organization`, then `spend_limits`, then `effective`, and call `list`. The full method name is `client.organization.spend_limits.effective.list(**params)`.

```python
# GET /v1/organizations/spend_limits/effective
summaries = client.organization.spend_limits.effective.list(**params)
```